**"Gets a stock price" leaves too much unsaid**

Those four words don't tell Claude which symbols are valid, what currency comes back, or what the tool can't answer. A better text for a `get_stock_price` tool says that the ticker must be listed on a major US exchange such as NASDAQ or NYSE, that the result is the latest trade price in USD, that it suits questions about a specific stock's current price, and that nothing else about the stock or company is returned. Purpose, when to use and avoid it, parameter meanings and caveats all go in the `description` field, whose detail is the most important factor in Claude API tool performance.